A vice president at a private equity fund has been asked to prepare a note for Monday's partners' meeting. The fund is putting money into AI projects meant to make its holdings more valuable, and the partners want to know whether Anthropic would work with them and where to start the conversation.

His note points to Anthropic's PE Partner program, which is aimed at private equity (PE) firms. Anthropic's invitation describes two conditions: the firm "is actively investing in AI-powered value creation," and it wants to empower its portfolio companies, the businesses it has invested in, with Claude. To firms that match both, Anthropic says, "we'd love to hear from you." His fund fits the first condition already, so the partners need to confirm the second. If they do, the place to get in touch is the contact-sales page at claude.com/contact-sales/pe-partner.